**Someone on our team got promoted to admin of the parent org. Where in the audit feed do I see what role they ended up with?**

Look for the activity type `parent_organization_member_updated` in the results of `GET /v1/compliance/activities`, the Compliance API endpoint that lists activities for your tenant. That activity is written when a parent-organization admin role is granted to a user or changed for them. The `user_id` field names the person whose admin role was set, and `role` is the role they hold on the parent organization now, after the change. An `action` field tells you whether this was a fresh grant (`"added"`), a change to an existing role (`"role_changed"`), or `"unspecified"`.

```
GET /v1/compliance/activities?activity_types[]=parent_organization_member_updated
```